Sofia's Model Context Protocol (MCP) server has grown past the base protocol and now uses official extensions. She assumes a general debugging tool will not understand them, and she has started sketching a small test client of her own.

She can check the MCP Inspector (`@modelcontextprotocol/inspector`) first. Beyond the base protocol, it supports five official extensions: MCP Apps, Skills, Tasks, Events and Enterprise-Managed Authorization. MCP Apps are rendered in the web client, so for those Sofia starts the default browser mode with `npx @modelcontextprotocol/inspector`, without `--cli` or `--tui`.

The Inspector also reads Server Cards, defined in SEP-2127, and uses them to import, compare and check HTTP servers. This list describes the Inspector's own support. For what other MCP clients handle, Sofia consults the Extension Support Matrix.